# Design note: a triage fleet with one cached system prompt

**Context.** Acme runs issue-triage agents written with the Python Claude Agent SDK. Each worker has its own checkout of the repository, and all of them use the `claude_code` preset, Claude Code's system prompt, with the same `append` instructions. Some jobs run the Claude Code CLI in non-interactive mode instead.

**Problem.** The preset embeds the auto memory location in the system prompt. That location defaults to an absolute path below `~/.claude/projects/`, named for where the repository sits on disk, so it changes with the user, the machine and the checkout. Workers end up with different system prompts and separate prompt cache entries.

**Decision.** SDK workers pair the shared `append` block with `exclude_dynamic_sections`:

```python
import asyncio

from claude_agent_sdk import query, ClaudeAgentOptions


async def main():
    async for message in query(
        prompt="Triage the open issues in this repo",
        options=ClaudeAgentOptions(
            system_prompt={
                "type": "preset",
                "preset": "claude_code",
                "append": "You operate Acme's internal triage workflow. Label issues by component and severity.",
                "exclude_dynamic_sections": True,
            },
        ),
    ):
        ...


asyncio.run(main())
```

Non-interactive CLI jobs pass the equivalent flag, `--exclude-dynamic-system-prompt-sections`.

**Requirements.** Python workers must run `claude-agent-sdk` v0.1.58 or later. A future TypeScript worker would need `@anthropic-ai/claude-agent-sdk` v0.2.98 or later and would spell the option `excludeDynamicSections`. Workers must stay on the preset object, because the option is ignored for custom prompts.

**Accepted cost.** The auto memory text now reaches Claude in the first user message, so Claude may follow that guidance less consistently. The team values cache reuse above that for this workload.